Four error codes are defined for a failed code execution result in a request to the Claude Messages API at `POST /v1/messages`: `too_many_requests`, `execution_time_exceeded`, `unavailable` and `invalid_tool_input`. The chosen value is written to the `error_code` field. The object holding that field sits in the `content` of a `code_execution_tool_result` block, and its own type is `code_execution_tool_result_error`.

```json
{
  "type": "code_execution_tool_result",
  "tool_use_id": "TOOL_USE_ID",
  "content": {
    "type": "code_execution_tool_result_error",
    "error_code": "too_many_requests"
  }
}
```